A voice assistant for small-shop owners reads sublease summaries aloud. The developer has two worries: listeners should not sit through an introductory sentence, and they should hear clearly when the agreement is silent on something like the security deposit.

Both are handled in the prompt sent to the Claude API. The sublease prompt in Anthropic's legal summarization example, which defaults to Claude Opus 5.6 (`claude-opus-5-6`), places two short instructions just before the document text:

```python
prompt = f"""Summarize the following sublease agreement. Focus on these key aspects:

{details_to_extract_str}

If any information is not explicitly stated in the document, note it as "Not specified". Do not preamble.

Sublease agreement text:
{text}
"""
```

The first instruction gives Claude a fixed phrase, "Not specified", for any detail the agreement does not state explicitly. The second, "Do not preamble.", tells it to skip introductory text. The assistant can watch for that fixed phrase and announce the gap to the listener.